**If the Models API says a Claude model has context management, then everything nested under it must be filled in too, correct?**

That assumption isn't safe. Overall support is one flag, `capabilities.context_management.supported`, but the sub-entry `context_management.compact_20260112` can be `None` and needs its own check before you use it. In the Python SDK that makes two separate `None` guards, since `capabilities` itself may also be `None`:

```python
m = client.models.retrieve("claude-opus-4-8")
if caps := m.capabilities:
    print(caps.context_management.supported)
    compact = caps.context_management.compact_20260112
    if compact is not None:
        print(compact)
```

`compact_20260112` is one example of an entry that can be empty, and some other capability entries can be `None` as well.